**`FederationRule` (Claude API object)**

A `FederationRule` is an authorization rule that binds an external OIDC identity to Anthropic. It evaluates its match conditions and mints an OAuth access token for the resolved target. That token is scoped to a single workspace where the rule is enabled. When the rule is enabled for more than one workspace, the caller chooses which one at exchange time. The Claude API returns this object from the Update Federation Rule endpoint.